`read` is the only built-in agent tool enabled for the anthropics/commerce-agents merchant agent on Managed Agents, and the platform uses it to load skill bodies. The `run_analysis` tool is absent from this path. The manifest, `agent.yaml`, declares no such tool, and the system prompt, `system.md`, carries no analysis rule.